Is an application broken because the Opus model it calls has lost its recommendation? For an application on Claude Opus 4.5, the answer is no: the model continues to work, although it is no longer the recommended choice. That combination is the meaning of the Deprecated status. Developers looking for the model to adopt in its place are pointed to Claude Opus 5.6, the current model in the Opus line.